Sofia, a frontend developer, wrote a broad permission rule so that Claude could run one-off packages freely. Since updating, her rule no longer seems to settle the matter when she works in auto mode.

Claude Code 2.1.327 (November 17, 2026) changed auto mode to ignore more allow rules that run any package. One example is:

```
Bash(pnpm dlx *)
```

The release also extended this to path or version forms of rules that auto mode already ignored, such as:

```
/usr/bin/npm run:*
```

For these commands, auto mode's safety check decides instead of the allow rule. Sofia's rule isn't mistyped, and rewriting an ignored rule with a full path such as `/usr/bin/npm` won't get auto mode to honor it. She should expect the safety check to judge each such command.